**Administrative controls in Claude Code 2.1.340**

Managed settings are the Claude Code settings that admins set for their organization. Claude Code 2.1.340, released on December 8, 2026, added a managed setting and several related controls and records.

The new managed setting was `lockedEffortLevel`. With it, an admin can lock the effort level for the organization.

A setting has no effect on a copy of Claude Code that never loaded it, and a gateway addition in the same release dealt with that case. The gateway setting `managed.require_loaded_settings` refuses requests from people whose Claude Code hasn't loaded the organization's settings. The gateway's audit events grew as well. Version 2.1.340 added sign-ins to them, along with the IP address and user agent of each request.

Gateway operators also received advance notice of a deadline. Claude Desktop stops accepting four settings on December 17, 2026, and `chatTabEnabled` is one of them. The release added startup warnings to the gateway for those four settings, nine days before the cutoff.

One more addition concerned Claude Tag, the feature through which Claude is used in Slack channels. On Enterprise plans, the release added a record in the Compliance API when Claude is first added to or used in a Slack channel. That record includes Slack IDs.

To see whether an installation has reached 2.1.340, run:

```bash
claude --version
```